**Paying twice for a long prompt after a refusal**

Lena's literature-review tool sends long cached prompts. When one model declines, she resends the request to a fallback model, a second model that can take it, and bears the cost of a cache miss there. She batches these retries in a nightly job.

The beta Messages API has a remedy, but the nightly job is too slow for it. A refusal's `stop_details` can include `fallback_credit_token`, an opaque code that refunds the cache-miss cost when the refused request is retried on the fallback model. Lena passes the value as `fallback_credit_token` on the retry request. It expires 5 minutes after the refusal, so the retry has to happen promptly, from the same workspace and platform.

The field is `null` when the refused model isn't eligible for a fallback credit, and in that case there is no token to attach.